**If Claude is connected to my CRM and email, can't I just trust the output and forward it?**

No. Read and evaluate any result from Claude before you use or share it, even when it was built from connected tools. Two requests make that review practical. Ask Claude to cite its sources, so you can trace each point back to the report, thread or file it came from. Ask it to state its assumptions as well, which shows you where context may be missing. You can put both into your first message, for example by requesting a citation in every slide footer and a last slide of assumptions. Anthropic's AI Fluency course has a name for this kind of evaluation: discernment.